Three console commands are planned for a choir-management app: change the Claude agent, show its history and retire it. The developer wants to know the least an operator must type to identify the agent in each.

It is the agent ID in all three. The PHP SDK's lifecycle calls for an existing Claude Managed Agents agent, all under `$client->beta`, take that ID as the first positional argument, with no name in front of it:

```php
$client->beta->agents->update(
    $agent->id,
    version: $agent->version,
    system: 'You are a helpful coding agent. Always write tests.',
);
$client->beta->agents->versions->list($agent->id);
$client->beta->agents->archive($agent->id);
```

The ID is the one that `$client->beta->agents->create()` returned and the app stored. In the update call, named arguments such as `version:` and `system:` follow it, and a change creates a new version because each version is immutable.